**`ENABLE_MEMORY` (guided demo, stage 3)**

`ENABLE_MEMORY` is the toggle switched on at stage 3, the last stage of the Agent SDK Workshop's guided demo, which runs one agent on one task through stages 0 to 3. The participant flips it in `config.py`. It uses the `hooks` primitive of the Claude Agent SDK for Python plus a persistence tool, and the outcome is an agent that remembers across restarts.